**Q: The nightly SHA bump PR from bump-plugin-shas showed up, but none of my pull request checks ran on it. Did I misconfigure something?**

That behavior is expected. Pull requests opened with GitHub's default `GITHUB_TOKEN` do not trigger `on: pull_request` workflows, because of GitHub's recursion guard. A GitHub App could be used to work around the guard, but the `bump-plugin-shas` action in anthropics/claude-plugins-community avoids one. It runs the validation inline, executing `claude plugin validate` on each plugin at its new SHA before it opens the pull request. The bump workflow run itself is therefore the CI evidence, and the pull request body links to that run so you can review the results.